# From Setup to Commit: A Contributor's Timeline for Claude Cookbooks

This sequence arranges the conventions in the CLAUDE.md file of Claude Cookbooks (anthropics/claude-cookbooks) by the point at which a contributor meets them.

**At the start.** Install the dependencies and the pre-commit hooks, then copy the example environment file and add an `ANTHROPIC_API_KEY` to `.env`.

```bash
uv sync --all-extras
uv run pre-commit install
cp .env.example .env
```

**When work on a change begins.** Name the branch `<username>/<feature-description>`.

**While writing code.** Follow the 100-character line length and use double quotes; the formatter is Ruff. In notebooks, the rules on mid-file imports (E402), redefinitions (F811) and variable naming (N803, N806) are relaxed.

**While iterating.** Use `make format` to format with ruff, `make lint` for linting, `make fix` to auto-fix issues and format, and `make test` to run pytest. Direct `uv` commands are also available: `uv run ruff format .` formats, `uv run ruff check .` lints, `uv run ruff check --fix .` auto-fixes, and `uv run pre-commit run --all-files` runs pre-commit.

**Before committing.** Run `make check`, which performs a format check plus linting. Formatting and notebook structure are also validated by the pre-commit hooks installed at the start.

**At the commit.** Write the message as a conventional commit, in which a prefix states the kind of change:

```
feat(scope): add new feature
fix(scope): fix bug
docs(scope): update documentation
style: lint/format
```

The first three patterns include a scope in parentheses, and the `style` example has none.